Letting Claude review an agent's earlier sessions to clean up its memory is possible on the Claude API, by way of the Managed Agents API. The capability has research preview status and works with a select set of models, among them Claude Opus 5.6, Claude Sonnet 5.6 and Claude Haiku 5.5. Its name is dreams, and one dream is one asynchronous curation job over a memory store and past transcripts.